**Checking API keys and access tokens in an MCP server**

An API key (a long password for the server) or an OAuth access token (a temporary secret identifying one person) accompanies every request that Claude makes to an MCP server using that sign-in option. Claude sends the secret but doesn't check it. The MCP server must check it on every request and refuse any request that fails. With an API key, the code reads the key from a request header and compares it with the stored copy. With OAuth, the code confirms that the identity provider issued the access token for that MCP server.